**`allowManagedHooksOnly` disables command-sourced plugins**

When `allowManagedHooksOnly` is `true` in Claude Code's managed settings, terminal sessions also disable every plugin that has a `command` source. Force-enabling does not create an exception here: a command-sourced plugin is disabled even if managed settings force-enable it through `enabledPlugins`. To allow such plugins, set `disableCommandPluginSources` to `false` explicitly. Leaving that key unset is not enough.

```json
{
  "disableCommandPluginSources": false
}
```